One constant can hold this beta name for four platforms, but the code that sends it needs a branch. On Bedrock InvokeModel the value goes in the body:

```json
"anthropic_beta": ["thinking-binding-controls-2026-08-01"]
```

On Vertex AI and on Claude in Amazon Bedrock it goes in the `anthropic-beta` header. The Claude API and Claude Platform on AWS use the same name, and Foundry is unconfirmed. A rejected header is handled with strip-and-retry. The feature being enabled is thinking block-binding controls: `thinking.block_binding` plus `input_transformations`.